An organization that registers its own Entra app for the Claude Office add-in needs two redirect URIs on it. `brk-multihub://pivot.claude.ai` serves the nested app authentication (NAA) broker in desktop Office and Outlook web. `https://pivot.claude.ai/msal-redirect.html` is the fallback for Excel, Word and PowerPoint on Office for the web. The claude-for-msft-365-install plugin's Entra app guide requires each to be added under the Single-page application (SPA) platform. If either is absent, or sits under a different platform, the resulting sign-in error is the redirect URI mismatch `AADSTS50011`.